**`agent.message` or `span.model_request_end`: the two preview endings (Python SDK)**

`agent.message` and `span.model_request_end` are the events that close a live preview in Claude Managed Agents (beta). The buffered `agent.message` is the normal ending: its snapshot is popped from the `previews` dictionary and replaced through `accumulate_managed_agents_event`. `span.model_request_end` is the fallback, signaling that no more deltas are coming. Whatever remains in the dictionary never got its buffered event, which can happen when a turn errors or is interrupted, so it is closed and cleared.

```python
match event.type:
    case "agent.message":
        preview = accumulate_managed_agents_event(
            previews.pop(event.id, None), event
        )
    case "span.model_request_end":
        for event_id in previews:
            print(f"closing preview for {event_id}")
        previews.clear()
```